Why a short model name can give an older or unavailable model

Tomás supports a game studio that uses Claude Code through a cloud provider. One programmer complains that she isn't getting Anthropic's newest release. Another is being pointed at a model his account hasn't enabled. Nobody has configured any model versions.

Both symptoms can come from running without pinned models. On a third-party provider such as Amazon Bedrock or Microsoft Foundry, unpinned aliases like `fable`, `opus`, `sonnet`, and `haiku` resolve to a built-in default model ID for that provider. The default can lag the newest Anthropic release, and the model it names may not yet be enabled in a user's account.

Tomás can take over the choice by pinning: he sets `ANTHROPIC_DEFAULT_OPUS_MODEL`, `ANTHROPIC_DEFAULT_SONNET_MODEL`, `ANTHROPIC_DEFAULT_HAIKU_MODEL`, and `ANTHROPIC_DEFAULT_FABLE_MODEL` to version-specific IDs for models that the studio's accounts have enabled.